Approval for a customer-managed encryption key (CMEK) is enough to block additions to a Claude Tag Bundle, and so is a setup in which Anthropic cannot rule out such a key. An organization in either position may still send remove-only requests to the Claude Tag API, a beta for Claude Enterprise organizations only. Its adding requests fail with status `400` and the error code `cmek_not_ruled_out`.